**`user_profile_billing_not_authorized` and `user_profile_not_billable` as a pair**

`user_profile_billing_not_authorized` and `user_profile_not_billable` are separate `403` codes in linked billing (Claude Platform OAuth, beta), yet one request can qualify for both. In that case the Claude API can return either code. A request that uses the wrong credential for a customer who also isn't linked is an example. Write handling that treats the two codes together, and when the causes of the returned code don't account for the refusal, go through the causes of the other one.